A spreadsheet for a public-library reading advisor on macOS 27 has one row per Claude model and an empty column headed "maturity of the Apple integration". The developer expects to research each row separately.

Every row gets the same value. Apple Foundation Models support on Claude Platform, delivered by the Claude for Foundation Models Swift package, is in beta on every model. On the Claude API it is offered through the Messages API, with beta status, for all models. The entry for `claude-sonnet-5` therefore matches the ones for `claude-opus-4-8` and `claude-haiku-4-5-20251001`. The package targets the server-side language model API introduced in the OS 27 betas, and APIs might change during the beta. It also requires Xcode 27 and iOS 27, macOS 27, visionOS 27 or watchOS 27, all in beta. The developer fills the column with "beta" and chooses a model on other grounds.